**Replaying an async conversation on a pre-4.8 model**

*My jobs all finished on `claude-opus-5-6`. To wrap up, I want to send the same history to an older model. Nothing is running anymore, so that should be fine, right?*

It will fail. Async tools on the Messages API need Claude Opus 4.8 or a newer model. An older model returns a 400 error for a request that has the wait tool, a running result (a `tool_result` with `status: "running"`), or a late result (a later `tool_result` for the same call). Your history still holds those blocks after the work has ended.

On the Claude API, your code can check a model before sending anything: read its `capabilities.async_tools.supported` value from the Models API. That check is especially useful for recently released models that aren't on the documented list of supported models.